**Q: Our Claude API integration uses extended thinking. We're moving to Claude 4.6 or newer. Keep the same thinking setup?**

No, update it. On Claude 4.6 and later models, move your thinking configuration from extended thinking to adaptive thinking. The control for how deeply the model thinks changes too: use effort to set thinking depth. In practice the migration has two parts. First, switch requests over to adaptive thinking. Second, wherever you tuned depth with the extended thinking parameter `budget_tokens`, tune it with effort instead. If your target is Claude 4.7 or later, removing `budget_tokens` is required, because those models return a 400 error for it.